Calls to six tools can be rewritten by a `PreToolUse` hook in Claude Code's auto mode without being denied for changed input: Bash, PowerShell, Monitor, Edit, Write, and NotebookEdit. The exemption isn't absolute. A Bash command asking to run outside the sandbox, or an earlier call in the same Claude response that any hook changed, can still trigger "a hook changed this call's input after auto mode reviewed it." It covers interactive terminal and VS Code sessions connected directly to the Anthropic API, and the hook must be a `command` hook in settings or a plugin's hooks file.